A clean install does not prove that a C# project's Anthropic packages match. After an upgrade for Claude API version `2026-10-21`, an outdated companion package installs beside the new SDK and can then fail at run time. The matching set is `Anthropic` 13.0.0, the earliest C# release on `2026-10-21`, with version 1.0.0 of whichever companions are in use, upgraded together: `Anthropic.Aws`, `Anthropic.Bedrock`, `Anthropic.Foundry`, `Anthropic.GoogleCloud`, `Anthropic.Mcp`, and `Anthropic.Vertex`. Amazon Bedrock offers `2026-10-21` only for Claude 4.7 and later models.